OpenTelemetry filters keyed on `claude-code` need attention for desktop Code tab sessions, because Claude Code 2.1.332 gave those sessions a different default `service.name` on November 25, 2026. One fix keeps the old name by setting the `OTEL_SERVICE_NAME` variable. The other fix updates the filters for the new default value, which is `claude-code-desktop`.